**Q: As I read it, Claude for Legal's privacy gap checker starts from a regulation, while its policy monitor starts from our own saved work. Have I got that straight?**

You have. Both agents are in the `privacy-legal` plugin of Anthropic's Claude for Legal. Privacy Reg Gap Checker diffs a new or changed regulation against current privacy policy and practice. Privacy Policy Monitor sweeps saved PIAs (Privacy Impact Assessments), DPA (data processing agreement) reviews and triage results for policy drift. Each has a slash command, shown here in that order:

```
/privacy-legal:reg-gap-analysis
/privacy-legal:policy-monitor
```

Whatever gaps or drift they report is a draft for attorney review, and any characterization of regulatory guidance is an aid to the attorney's analysis rather than Anthropic's legal position.